The owner of a three-person recruiting agency has a client call in ten minutes. She needs a quick recap of where things stand with that client, has one question about the deal, and would like a new referral entered into her CRM afterwards.

She keeps her sales data in Close CRM, and the Close MCP server connects it to Claude via the Model Context Protocol (MCP). The server's Claude marketplace listing says it enables Claude to do three kinds of work: answer questions, summarize information and perform actions in Close. Her recap is a summary, and her query about the deal is a question. Entering the referral is an action. Because creating a lead writes data, it depends on her having allowed writes during setup; creating a lead is the listing's example of a safe write.